Where cancers are defined by biomarkers, drugs compete inside segments like EGFR-mutant, ALK-positive and KRAS G12C, so a competitive map is best split along those patient groups. A rare disease may instead be pursued by small molecules, mAbs and gene therapies that all aim at one endpoint, which calls for comparing the approaches class by class. The synthesis phase of asset-comps, in the `anthropics/life-sciences` GitHub repository, names these two arrangements organization by patient segment and organization by mechanism class.